**Multiple Google Drive files in one chat**

The Google Drive connector lets a user add several files to a single Claude chat, which gives Claude comprehensive context. The condition is size: the documents must fit within the conversation's context window, the amount of content the conversation can hold. Files are added by clicking the plus sign and selecting "Add from Google Drive."